**Q: What is Parallel Search? I saw it in the Claude marketplace and can't tell what it's for.**

Parallel Search is a plugin that gives Claude web search, web research and web scraping for public pages. Its listing is at claude.com/marketplace/plugins/parallel-search, and it has an "Add to Claude" button for adding the plugin. The scraping it describes covers public pages. The listing sums up the plugin's job as searching the web, reading specific pages and comparing sources side by side, and it also mentions deep research reports that cite original sources.